Code that reads the cost value from API responses in the Python Claude Code SDK, which later became the Claude Agent SDK, depends on a field name that changed early in the library's history. Before version 0.0.13 the field was called `cost_usd`. That release renamed it, and the name to look for from 0.0.13 onward is `total_cost_usd`.